`GET /api/v2/spaces` lists Confluence Cloud spaces and is also the way to turn a space key into an ID. The confluence-api skill in Anthropic's claude-tag-plugins repository notes that v2 space IDs are numeric, not the string key, and shows the lookup with the example key ENG:

```
GET /api/v2/spaces?keys=ENG
```

The endpoint filters as well by `ids`, `type` (`global` or `personal`), `status` (`current` or `archived`) and `labels`.